A retiree brings a shoebox of letters to a law school clinic and says someone keeps phoning about a bill he does not recognize. The student wants to sort out what matters first. When the clinic has provided no template, the `/legal-clinic:client-intake` skill in Anthropic's legal-clinic plugin (anthropics/claude-for-legal) uses a default consumer intake.

The questions begin with the type of debt or dispute. They then turn to who is contacting the client and how, which the skill marks as relevant to the FDCPA (Fair Debt Collection Practices Act). Documentation comes next: contracts, statements and collection letters, which is where the shoebox comes in. The intake also asks whether anything has been filed against him, and ends with timeline urgency, meaning answer deadlines, garnishment or a judgment.